**`onLeave` in the Zoom RTMS OpenAI/GPT summarization example**

`client.onLeave` has two jobs in the OpenAI/GPT summarization example of the Zoom plugin's RTMS skill (anthropics/knowledge-work-plugins). It first stops the periodic summary timer with `clearInterval(summaryInterval)`. It then rebuilds the full transcript and requests a final summary from `gpt-4`, using a system prompt with four headings.

```javascript
client.onLeave(async () => {
  clearInterval(summaryInterval);
  const fullTranscript = transcripts.map(t => `${t.speaker}: ${t.text}`).join('\n');
  const summary = await openai.chat.completions.create({
    model: "gpt-4",
    messages: [
      { role: "system", content: `Create a comprehensive meeting summary with:
- Key topics discussed
- Decisions made
- Action items with owners
- Follow-up items` },
      { role: "user", content: fullTranscript }
    ]
  });
});
```